A campsite-booking concierge already has working browser automation in Python. What it lacks is the glue for letting Claude drive: repeating the call-and-respond cycle, keeping the browser on permitted sites, and asking a person before a reservation is confirmed.

The SDK can supply that glue. On October 7, 2026, Python SDK 1.12.0 and TypeScript SDK 0.132.0 added classes, in beta, for the browser use tool and the computer use tool. The developer subclasses one and writes one method per tool against their own browser or desktop automation.

The SDK then runs the tool loop, the URL and file policies that the developer sets for the browser, and the developer's approval callback. For the concierge, that means subclassing the browser use class, setting URL policies for campsite sites, and placing the confirmation prompt in the callback.